**Embedding model: input and output**

An embedding model takes text as input and outputs a long list of numbers, and that list is the text embedding. Every number in it ranges from -1 to +1, and the numbers represent different qualities or features of the input text. In a RAG (retrieval-augmented generation) pipeline built with the Claude API, an embedding model produces the representations that semantic search uses for the user's question and for each document chunk.